`route configured` and `Registered tunnel connection` are the log messages that mark a healthy stack in the MCP tunnels quickstart for Claude Platform, a research preview. The `mcp-proxy` container logs `route configured` once, for the `echo` route to the sample MCP server. The `cloudflared` container logs `Registered tunnel connection` four times. Because the containers need a few seconds to start, a log command that returns nothing should be run again.